**`anthropic-version` and `anthropic-beta` on Delete a Memory Store**

`anthropic-version` and `anthropic-beta` are the two headers defined for Delete a Memory Store, the Claude API's beta endpoint on Amazon Bedrock that irreversibly removes a memory store. Both are optional. The first, `anthropic-version`, takes a string. The second, `anthropic-beta`, takes an array of `AnthropicBeta` values. They accompany a request to this route:

```
DELETE /anthropic/v1/memory_stores/{memory_store_id}
```